**Handling Sanity schemas from Claude**

Deploying a schema, getting a schema and listing workspace schemas are the three schema operations reflected in the tool names `deploy_schema`, `get_schema` and `list_workspace_schemas`. Schemas are one of three things, alongside content and configuration, that a Claude marketplace listing says can be set up for a new project through chat. The tools and that claim both belong to the Sanity connector for Claude.